**Q: When does the ip-legal clearance skill flag a name as misleading, or as a problem because it contains a place?**

These are two separate rows in the knockout table of the `/clearance` skill in Anthropic's claude-for-legal repository, which lists defects intrinsic to a mark. According to the table, a mark is deceptive or deceptively misdescriptive when it misrepresents a material feature. It is flagged when the mark suggests a quality the goods don't have and that quality would matter.

The other row, primarily geographically descriptive or deceptive, concerns a mark that is primarily a place name, where the goods come from that place or don't. Two patterns trigger it: a place name plus a generic term, or a place name on goods where customers would assume that origin.